A null on a grouped row of the legacy Claude Enterprise cost report can be legitimate. Code execution has no context-window tier, so `context_window` (otherwise `0-200k` or `200k-1M`) may be null. Cost not tied to a model, including code execution and some flat fees, can leave `model` null instead of a `models[]`-style name like `claude-opus-5-5`. An unset region nulls `inference_geo` (`global` or `us`), and `inference_geos[]=not_available` selects those rows. These three fields, plus `speed` (`fast` or `standard`), are always null in `GET /v1/organizations/analytics/cost_report` (scope `read:analytics`) when `group_by[]` omits them.